An advisor with both a CRM and a meeting-intelligence tool connected gets no question about which one rules, because the CRM's household record is authoritative by definition and the meeting tool merely adds color. Nor is there a question about the held-away alts check, which consults an alts platform only if the prep document isn't already reading its holdings. These two routes are defined rather than asked about in the `pre-meeting` skill, part of Anthropic's Claude for Financial Advisors plugin.